**Finding timing and usage data after a team run**

After an agent team finishes, you may want its final text, how long it took, and which agent called which tools. The September 18, 2026 Claude Cookbook notebook "Multi-agent teams under latency pressure and budgets" (Python) puts these in one dict. The final text is under `answer`, rounded elapsed time under `seconds`, the count of spawned helpers under `helpers`, and the latency budget under `budget`. Total tool calls are under `tool_calls`, per-agent counts under `usage`, and every recorded entry under `log`. That dict is the return value of `run_team`:

```python
result = await run_team(QUESTION, latency_pressure=True)
result["seconds"]
```